**Which non-text parts of a request can upset Claude's prompt cache?**

*I diffed the prompt strings and they match. My router tweaks options per request, though. I thought only wording counted.*

Wording is not the only thing that counts. When Claude prompt caching behaves unexpectedly, verify that these four stay consistent between calls:

1. `tool_choice`
2. image usage
3. the thinking configuration
4. `output_config.effort`

Log them for two consecutive requests and see whether your router alters any. Changing `tool_choice` invalidates the cache, and so does a change in the presence or absence of images anywhere in the prompt, not just in the part you cached. In both cases a new cache entry has to be created, and the tokens written to it show up in `usage` as `cache_creation_input_tokens`.